**Coordinates in the browser toolset**

Coordinates used by `browser_toolset_20260801` are viewport pixels, measured in the frame of a full-viewport screenshot. A driver written with the Anthropic Python SDK should capture the viewport, not the full page, at device scale factor 1; otherwise it has to scale the coordinates itself. Image size is also the driver's concern. The SDK never resizes an image, and the API rejects any image that exceeds the model's image limits.